An office-supplies wholesaler's developer is replacing a manual hand-off with a Python script. The sales team's plugin is already packaged as `dist/sales-toolkit.zip`, and the question is how to hand that archive to Claude.

The Plugins API for Claude Enterprise organizations takes it as a new version of the existing plugin. In the Python SDK, open the archive in binary mode and pass the open file inside a list as `files`, with the plugin ID as the first argument:

```python
client = anthropic.Anthropic()

with open("dist/sales-toolkit.zip", "rb") as archive:
    version = client.organization.plugins.versions.create(
        "plugin_01Hq3vX8kZcN2mB7pR4tY9wL",
        files=[archive],
        release_notes="Adds the call-prep command.",
    )

print(f"id: {version.id}")
print(f"manifest_version: {version.manifest_version}")
```

The call returns the version and requires an Enterprise Admin API key with the `write:plugins` scope. It works for an organization-owned plugin in a `manual` marketplace, and the manifest's `name` must match the plugin's `name`. A pinned plugin stores the version without serving it until someone chooses it.